# How to switch doc tabs in Claude Docs without a mouse

A doc in Claude Docs can hold several tabs, called doc tabs so that nobody confuses them with the Tab key. Claude Docs is available on Free, Pro, Max, Ultra, Team, and Enterprise plans. On Windows keyboards, the Return key is labeled Enter.

1. Press Escape to leave the text. Focus usually lands on the doc tabs button, which sits at the start of the doc's toolbar above the text. In that toolbar, the Left arrow and Right arrow keys move between buttons, Home and End jump to the first and last, and Return uses a button.
2. Press Return on the doc tabs button to open the list. If focus isn't already on a doc tab, press Tab until you reach the list.
3. Move through doc tabs and headings with the Down arrow and Up arrow keys, or jump to the ends with Home and End. The Right arrow shows the rows under a doc tab (its subtabs, plus any headings listed under the doc tab you're on), and the Left arrow hides them.
4. Press Return or Space to open the doc tab and move into it, or to move to a heading in the text. Escape closes the list instead.

Step 2 changes when the list is already shown beside the text, because the doc tabs button doesn't open it then. Press Tab from the doc's toolbar to reach it, or find the "Tabs" landmark with a screen reader. In a doc you can only view or comment on, Escape from the text goes straight to that list, and if the toolbar has no buttons for you, Tab from the panel's header reaches it too.